**Managing an organization's webhook endpoints in the Claude API**

Six operations cover the management of an organization's webhook endpoints in the Claude API. An organization can add an endpoint, list its endpoints, fetch one by ID, change one, delete one, and replace the signing secret of one. Creating and listing use the base path directly, while the other four add a `{webhook_endpoint_id}` segment that identifies a single endpoint. The base path is:

```
/v1/organizations/webhooks
```

Together these calls form the organization Webhooks API, which is in beta.